**Q: Repo lives on our build server. Claude should run the test suite there and patch whatever fails. Which tools?**

Two client-side tools from the Claude API's Anthropic-provided set: bash and text editor. Client-side means the calls are executed by your harness, the code you run around Claude, so the work happens in your own environment.

- **Bash** handles the test runs. Claude emits shell commands, and your harness executes them.
- **Text editor** handles the patches. Claude views, creates and edits files through your implementation.

Neither needs to be written from nothing, because Anthropic supplies a reference implementation for each tool.